Moving Claude from a tool for looking things up to one that tells a company how to run depends, in one CEO's view, on teaching it the specifics of the business. He paired that step with training employees and building their trust. The view belongs to David Humphreys, Chairman and CEO of the roofing manufacturer TAMKO Building Products, who offered it as part of his advice to fellow CEOs when speaking with Anthropic.